**Q: Slight panic. I asked Claude to clean up a SharePoint library and it deleted a whole folder. Is it gone for good?**

No. When Claude deletes through the Microsoft 365 connector, it uses the `sharepoint_delete_item` tool, which moves the file or folder to the recycle bin. The tool doesn't delete anything permanently. A folder goes to the recycle bin together with its contents, so look there for both the folder and the files that were inside it.

The tool requires the `Files.ReadWrite.All` permission. It also works in OneDrive wherever you already have edit access, since OneDrive for Business stores files in a SharePoint library.